# Troubleshooting: missing values in `usage_report` (TypeScript Agent SDK)

These entries cover `SDKUsageReport`, the experimental structured `/usage` report that TypeScript Agent SDK v0.3.273 and later export. It arrives as `usage_report` on the `SDKAssistantMessage` that delivers a `/usage` result.

**`rate_limits` is `null`.**
This field normally holds the plan's usage rows (`limits`) and its usage-credits spend (`extra_usage`). Claude Code sets it to `null` when it couldn't get the plan's usage. One cause is an OAuth token for the session that lacks the `user:profile` scope.

**A row in `limits` has no `severity` or `is_active`.**
Check the SDK version. Before v0.3.277 both fields were declared optional and nullable, and a row could arrive without them. When present, `severity` is the server's reading for the meter's color (such as `normal`, `warning` or `critical`), and `is_active` is `true` on the row the server chooses for a single-value indicator.

**`extra_usage` is absent.**
The block is present when the plan has usage credits. It reports the spend and cap for the billing period as the server gives them, in `is_enabled`, `monthly_limit`, `used_credits`, `utilization` and an optional `currency`.

**Credit amounts look a hundred times too large.**
Amounts are in minor units of `currency`. For USD they are cents, so a `used_credits` of 1250 is $12.50.

**`is_enabled` is `false`.**
Usage credits can't pay for requests while this value is `false`.

**`monthly_limit` is `null`.**
The account has no spending cap of its own. On Team and Enterprise plans, don't display this `null` as unlimited.